**I'm building our onboarding flow. Should the UI show "EFS active" as soon as our backend sets the eligible mark on a user profile?**

Not yet, because the mark is only your half of the process. Under Enterprise Frontier Safeguards (EFS) for customer traffic, a beta feature, you check the customer's eligibility on your own systems and then mark their user profile, the API record that identifies that customer's requests, as eligible. Anthropic decides next, and it can approve or decline. Your flow needs to wait for that outcome and handle both results.

One arrangement works differently. If Anthropic has told you that your customers apply directly, you neither run the check nor set the mark.